**Our Claude Managed Agents agent has been updated a few times and I want to see which versions exist. I don't even have its ID handy. Where do I look?**

Three `GET` endpoints read agents, and you can walk through them in order:

```
GET /v1/agents                       ListAgents
GET /v1/agents/{agent_id}            GetAgent
GET /v1/agents/{agent_id}/versions   ListAgentVersions
```

ListAgents lists your agents so that you can find the right one. GetAgent returns the details of that single agent, and ListAgentVersions lists its versions, which answers your actual question. The Go SDK names them `client.Beta.Agents.List`, `client.Beta.Agents.Get` and `client.Beta.Agents.Versions.List`. Since Managed Agents is in beta, direct HTTP calls carry `anthropic-beta: managed-agents-2026-04-01`.